Audit logging and the principle of least privilege are two of the best practices in the authorization-patterns reference of the Zoom plugin, a partner-built Claude plugin in Anthropic's knowledge-work-plugins GitHub repository. Audit logging means logging all authorization decisions. Least privilege means requesting only the OAuth scopes, the permissions granted to an access token, that the Zoom integration needs. Both are advice for the developer's own backend rather than descriptions of Zoom's internal mechanisms.